An illustrator has a folder of brush packs and printable coloring pages. He would like to charge for the brush packs, hand out one coloring page at no cost, and check later whether anyone was interested. The files are kept in Folder.

The Folder plugin in the Claude Marketplace has a skill named `folder-selling` that covers selling or giving away files and folders from Folder. Its topics are connecting Stripe, what can be sold, prices, free downloads and emails, previews, changes, and how a product did.

It is meant for when a person asks to sell or give something away. The illustrator could ask Claude about connecting Stripe, whether the brush packs can be sold, and setting a price. For the coloring page he would ask about free downloads, and afterward he would ask how each product did.